To find out whether a person at Anthropic has looked at your organization's Claude Platform data, read the Activity Feed of the Compliance API and look for events named `anthropic_access`. One is recorded each time Anthropic personnel view covered data, though some of an organization's data lies outside that coverage. The feature that produces these events is called Access Transparency.